**Reference card: finding and authenticating to the Claude Admin API**

**Purpose.** The Admin API turns organization management that is otherwise done by hand in the Claude Console (platform.claude.com) into code. Its resources include members and their roles, invites, workspaces and their members, and API keys. Typical jobs are adding and removing staff automatically, controlling who has access to which workspace, and auditing API keys.

**Who has it.** Claude Console organizations and Claude Enterprise organizations. Check availability before reusing Console guidance on Enterprise, because most of the Admin API overview covers Console organizations only.

**Where the endpoints live.** The SDK groups them under one organization namespace, spelled to suit each language.

| Environment | Entry point |
| --- | --- |
| SDK default, as in Python | `client.organization` |
| C#, Go | `client.Organization` |
| Java, Rust | `client.organization()` |
| PHP | `$client->organization` |
| `ant` CLI | `ant organization` |

A Python call that lists members shows the namespace in use:

```python
import anthropic

client = anthropic.Anthropic()

users = client.organization.users.list(limit=10)

for user in users:
    print(f"{user.id}: {user.email} ({user.role})")
```

The loop fetches further pages automatically, so `limit` is the page size and not the total.

**Which header carries which credential.**

| Credential | `x-api-key` | `authorization: Bearer` |
| --- | --- | --- |
| Console Admin API key (`sk-ant-admin...`) | Yes | Yes |
| Organization-scoped personal or service account key | Yes | Yes |
| Access token with the `org:admin` scope | No | Yes |

Keys can go in either header, and the access token goes in the bearer header.